**I spotted `ML-DSA-65` in Claude's sign-in metadata. So my app might receive ID tokens signed with it, right?**

No, that value comes from a different list. The discovery document for signing in with Claude (beta) has two algorithm fields.

`id_token_signing_alg_values_supported` covers the ID tokens that your app receives. It holds only `ES256` and `RS256`, and each app uses one of the two.

`token_endpoint_auth_signing_alg_values_supported` covers authentication at the token endpoint, and it is the longer list: `ES256`, `ES384`, `ES512`, `ML-DSA-44`, `ML-DSA-65`, `ML-DSA-87`, `PS256`, `PS384`, `PS512`, `RS256`, `RS384`, and `RS512`.

`ML-DSA-65` appears only in the second field, so it applies to token endpoint authentication and never to ID token signatures.